Core Maintainer review is the formal evaluation of a Model Context Protocol (MCP) Specification Enhancement Proposal (SEP) that has the status `in-review`. It considers four things: the working prototype, the benefit to the MCP ecosystem, community support and consensus, and how well the proposal fits the roadmap and the design principles.